Network access, customizability and compliance were the key reasons Anthropic saw organizations choose to run Claude Code sessions on their own compute. The compliance motive was about keeping source code and build artifacts on infrastructure those organizations control. Anthropic drew these observations from its preview program for Claude Code self-hosted environments and published them on August 6, 2026.